A product analyst named Hiro wants to count how often his company's writing assistant is answered by a backup model instead of the one first requested. His teammate proposed judging by writing style, which nobody trusts.

For server-side fallback requests, the beta Messages API (`POST /v1/messages`) gives a definite signal. If `usage.iterations`, the per-iteration token breakdown, contains an entry of type `fallback_message`, a fallback model served the response. In Python, on the parsed JSON:

```python
served_by_fallback = any(
    e["type"] == "fallback_message"
    for e in response["usage"].get("iterations") or []
)
```

That entry is the terminal one of a fallback-served turn: it takes the place of `message` for the iteration that completed the returned message, and its `model` field names the model. A hop that declined, and the serving hop's earlier tool-loop iterations, still produce ordinary `message` entries.